**Q: I'm new here and confused about where outcomes "live." I know how to reach Claude, but which API exposes them, and am I limited to a handful of models?**

Outcomes live in the Managed Agents API. An outcome tells a Claude Managed Agents session what the finished result should look like and how to measure it, and you start one by sending the session a `user.define_outcome` event.

That API is the route on all three supported platforms: the Claude API, Claude Platform on AWS, and Claude Models on Google Cloud (Anthropic managed). For these platforms, Managed Agents is listed with the status beta and with support for all models, so the feature isn't reserved for a small subset. Requests need the beta header `managed-agents-2026-04-01`.